Work items in an environment on Claude Platform on AWS can still be processed under an AWS IAM policy that denies the `Create*`, `Update*`, `Delete*` and `Archive*` wildcards. Those patterns miss polling at `GET /v1/environments/{id}/work/poll`, posting results to `POST /v1/environments/{id}/work/{work_id}`, and the three POST routes that add `/ack`, `/heartbeat` or `/stop` to that work item path. One action authorizes all five, and blocking them means denying it by its own name: `aws-external-anthropic:ProcessEnvironmentWork`.